**Keeping a per-session record of allowed traffic in openshell-policy**

Working out what network access an agent really used requires a lasting file of allowed decisions for each Claude Managed Agents session. The openshell-policy quickstart in anthropics/claude-quickstarts keeps that file at `state/ocsf/<profile>/<session>-gateway.jsonl`, where a profile is a kind of agent. The records come from the OpenShell gateway's `WatchSandbox` stream, covering all sandboxes that carry the label `app=openshell-policy`, and the session and profile are written into the `unmapped` object of each OCSF event. Saved resume cursors, one per stream, let collection pick up again after a restart. The command that does this work is `agentpolicy collect-audit`.